After a request like "Schedule a dentist appointment for next Friday at 10 AM," the event may not open the way it should. The things to inspect are on the calendar app's side: whether one is installed at all, whether the app you prefer has been made the default for calendar events, and whether it is running its current version. These are the troubleshooting steps for calendar events in Claude for iOS.